An online retailer is moving its product-review follow-ups from one-at-a-time calls to a bulk job. The existing calls tell Claude's API to discard earlier reasoning when the conversation history has been edited. The developer looks for one switch covering the whole job and isn't sure where the option lives.

In the Message Batches API, the option is written per item. It is `prefix_mismatch_behavior`, held in the `block_binding` object, and it controls what happens to a thinking block that fails the prefix check, meaning the content before the block changed. Put `block_binding` inside `thinking` within each item's `params`. One item's `params` would include this fragment:

```json
{
  "thinking": {
    "type": "adaptive",
    "block_binding": {
      "prefix_mismatch_behavior": "drop_block"
    }
  }
}
```

The value `"drop_block"` discards invalid blocks. Using `"error"` in the same position makes the item resolve as `errored` when a block fails.